**Separate variations, not a merged answer**

A caller who runs the Claude Cookbook orchestrator-workers example gets each worker's output as its own item, because the code has no closing LLM step that combines them. Every item is a dictionary with `type` (the subtask's label), `description` (the instructions the orchestrator wrote) and `result` (the generated content). The list comes back next to the orchestrator's analysis text.

```python
return {
    "analysis": analysis,
    "worker_results": worker_results,
}
```

That dictionary is what the Python method `FlexibleOrchestrator.process()` returns once it has printed the results.